A small business owner who wants cash projected 30, 60 and 90 days ahead, with confidence bands expressed as percentage variance and with risks flagged by name, can get that forecast as a short chat summary plus an XLSX workbook to download. The workbook is made using the xlsx skill. The forecast itself comes from cash-flow-snapshot, a skill in Anthropic's Small Business plugin, published in the GitHub repository anthropics/knowledge-work-plugins.